At most seven daily buckets come back from the Claude API's legacy cost report when the request doesn't ask for a different page size. A caller of `GET /v1/organizations/cost_report` can shrink a page down to a single bucket or stretch it up to 31. The setting counts time buckets, not the cost items inside them, and it is the optional `limit` query parameter (default 7, range 1 to 31).

```bash
curl -G https://api.anthropic.com/v1/organizations/cost_report \
    -H 'anthropic-version: 2026-10-21' \
    -H "Authorization: Bearer $ANTHROPIC_API_KEY" \
    -d 'starting_at=2025-08-01T00:00:00Z' \
    -d 'limit=14'
```